Common workflows, an organization's procedures and an individual's personal way of working can each be covered by a packaged capability for Claude. For the first, Claude already includes built-in ones. For the second, a user adds the organization's procedures. For the third, the user builds one from scratch. In all three cases the capability is a skill, part of what Anthropic calls Agent Skills.